To keep a long conversation with Claude from exceeding model limits, the Claude Cookbook's instant compaction demo in Python compacts it when the current context plus an estimate of the incoming message reaches a set token count, 12000 by default. At that moment the prepared summary, called the session memory, is swapped in. The setting that holds this number is the `context_limit` parameter of `InstantCompactingChatSession`, and `chat()` tests it as follows:

```python
if self.current_context_window_tokens + estimate_tokens(user_message) >= self.context_limit:
    self.compact()
```